A company sells a white-label car-wash booking bot. It recorded one polished sample conversation, Claude's reasoning included, and wants to replay it as starter history for every customer. Each customer uses its own account and its own brand instructions.

The reasoning lives in thinking blocks, each with an encrypted `signature`. That signature works across platforms, so a move from the Claude API to Microsoft Foundry isn't the obstacle. Two other limits are. Blocks from some models work only in the account that produced them or in a linked account, and unrelated customers' accounts are neither. Also, on models with preserved thinking, a block is tied to the system prompt, tools and messages that came before it, so swapping in each brand's instructions changes what the block depends on.

Before shipping the recording, the company needs to check whether either limit applies to the model that produced it.